**SharedArrayBuffer and HD features in the Zoom Meeting SDK for Web**

SharedArrayBuffer is a prerequisite for several features of the Zoom Meeting SDK for Web: sending 720p video, 1080p video for webinar attendees, and background noise suppression. A site must enable COOP/COEP headers to meet that requirement. According to the browser support reference in the partner-built Zoom plugin for Claude, these features are then available on Chrome, Firefox, Safari, Edge, iOS/iPadOS and Android. Receiving 720p video is different, since it is supported on all six platforms with no SharedArrayBuffer condition attached.